**I've just started looking at the Theme Examples plugin for the Claude desktop app. Am I right that I pick a single animated background and it applies to everything? And how would I find out what the choices are called?**

Not quite. The Theme Examples plugin sets its animated backdrops one per project or one per session, so the backdrop behind the chat is tied to a project or a session. To see the choices, run this command:

```
/custom-theme list
```

It names the backdrops, of which the plugin has thirty-eight. Each one is an animated background shown behind the chat in the desktop app, with frosted-glass panels.